The `k12-lesson-plan-creation` skill (anthropics/k12-teacher-skills), on its Word path, tells Claude never to write layout code and never to edit a generated document directly. Every change goes into `lesson.json`, the lesson's content file, and is re-rendered, which the skill describes as instant. It also tells Claude not to open, cat, head or grep the renderer scripts, meaning everything in `scripts/`, because their behavior is fully specified by `rendering/docx.md`.